**There are two dollar columns in the Claude spend export. Which one do I give finance as our real cost?**

Give them `total_net_spend_usd`. In the spend report CSV exported from Analytics on Claude Team and Enterprise plans, net spend is your cost in USD after any discounts, credits or negotiated rates have been applied, which makes it the amount you actually spent. The other column, `total_gross_spend_usd`, is gross spend: the cost in USD before any discounts or credits. On a seat-based Enterprise plan with usage credits enabled, keep in mind that the export reflects only spend exceeding your seat allotment.